**Q: What counts as a valid homepage when publishing a Claude Linked billing app? Any working URL, right?**

A working URL isn't enough. To publish a Linked billing app (Claude Platform OAuth, beta), the homepage has to be on a domain of your own. A hosting service's shared domain doesn't qualify. You must also be able to change that domain's DNS records, since publishing can ask you to add a record that proves control. The exception is a domain that your organization has already proven: you don't need DNS access for it again. In the Claude Console, set the homepage either on the app's **Appearance** tab or in the **Prove your domain** step of the checklist on the app's page.